Fallback credit covers only the tokens that the refused request read from the prompt cache. It is a beta feature of the Claude Messages API: a refusal returns a token, and a retry on another model that includes it pays the cache read price, not the write price, for that cached part. The refusal itself and the retry's other tokens are billed as usual.